**I'm new to JWTs, but checking a signature looks like a few dozen lines. Should I write my own verifier for Claude's auto-connect tokens?**

Don't. Auto-connect is Claude's name for Enterprise Managed Auth, which lets organizations on Team and Enterprise plans connect users to your MCP server without an OAuth consent screen. Claude sends your authorization server a signed JWT, the identity assertion, and the server validates it before returning an access token. For that validation, use the JWT validation built into your authorization server product, or the library its vendor provides, rather than custom signature verification. You may still need to add checks around the library, such as confirming that the `typ` header is `oauth-id-jag+jwt` if the library doesn't do so.